**A near tie at 5% paused, a wide gap at 10%**

Long breaks before 5% of turns barely separated the Claude API's two prompt cache durations in Anthropic's Claude Sonnet 5.5 triage runs: the shorter one averaged 5% more, too little to exceed run-to-run variation. That result owed something to chance, since the randomly chosen breaks fell where the cached prefix was small. Once 10% of turns followed a long break, every run went to the 1-hour duration, with the alternative costing 36% to 73% more and 54% more on average. The costlier alternative was the 5-minute prompt cache.